For a school's team jerseys, Rafael's Model Context Protocol (MCP) server must let a coach pick one or two colors. He has been offering three separate yes/no boxes and discarding orders where all three are ticked.

A multi-select enum in a form mode elicitation `requestedSchema`, the schema describing what an MCP server asks the user for, handles this. It has `"type": "array"`, can set `minItems` and `maxItems`, and takes an array as its `default`. Without titles it uses `"items": {"type": "string", "enum": ["Red", "Green", "Blue"]}`. With titles, `items` holds `anyOf`:

```json
{
  "type": "array",
  "title": "Color Selection",
  "minItems": 1,
  "maxItems": 2,
  "items": {
    "anyOf": [
      { "const": "#FF0000", "title": "Red" },
      { "const": "#00FF00", "title": "Green" },
      { "const": "#0000FF", "title": "Blue" }
    ]
  },
  "default": ["#FF0000", "#00FF00"]
}
```

The keyword differs by kind: titled multi-select enums use `anyOf`, while titled single-select enums use `oneOf`.